Enterprise admins who want to manage whether and how Claude browses the web in its own side panel go to Organization settings → Cowork. Subscribers on the Pro, Max, Ultra and Team plans find the feature in the Cowork desktop app. The feature in question is the built-in browser that Anthropic provides in Claude Cowork for tasks involving sites, pages and forms.